A newsroom's research assistant, running on Claude Opus 5.5, reaches a photo archive and an editorial calendar hosted by outside vendors. It takes whatever tools those servers currently advertise, and the servers keep the names an intern gave them. The desk wants to adopt Claude Opus 5.6.

The assistant relies on the MCP connector, so two migration steps concern it. The first is to pin the MCP tool lists, a capability that is in beta and applies to anyone using the MCP connector. The second is to rename any MCP server that the API rejects. Trying both servers in a development environment before switching production traffic shows whether either one needs a new name.

Both steps hold for migrations to Claude Opus 5.6 from Claude Opus 5.5, 5, 4.8, 4.7, 4.6, 4.5, 4.1, Claude Sonnet 5.5, or Claude Sonnet 5.